**Should I keep my anti-Markdown prompt on Claude Fable 5.1?**

*For ages I've pasted the same long block into every Claude system prompt: prose only, no bold, almost no lists. I assumed it was harmless on any model. On Claude Fable 5.1 the output now lacks structure even where it would help. Why?*

A strict anti-Markdown prompt isn't harmless everywhere. Depending on the model, rules that tight can suppress structure the content actually needs. Claude Fable 5.1 already formats sparingly, so the block pushes it further in a direction it leans by default.

On Claude Fable 5.1 you have two options: remove the block entirely, or replace it with a shorter formatting rule. Because the effect depends on the model, reconsider the block for each Claude model you use it with.